**Going from 5 minutes up to 1 hour mid-conversation rewrites Claude's whole cache, so I assume the opposite direction is just as costly?**

The two directions differ. Stepping down from the 1-hour prompt cache duration to the 5-minute one triggered no rewrite in Anthropic's tests of October 21, 2026. On the Messages API, with Claude Fable 5.1, Claude Opus 5.5, Claude Sonnet 5.5 and Claude Haiku 5.5, a 5-minute request sent into a conversation cached at 1 hour read everything from the cache and wrote only its new turn, 12 times out of 12. The full rewrite you're thinking of belongs to the upward switch, where the first 1-hour request that adds a turn writes the whole prompt at the 1-hour price.